To learn how much her eval score wobbles, the developer of a library-catalog assistant ran her current Claude API setup several times and saved the transcripts. She then began writing a new harness to characterize the workload before comparing models on cost.

Most of that harness is unnecessary. A cost-reduction search over model tier × effort opens with a round-0 diagnostic of three signals, taken before the grid spends anything. Two of them, output-token share and turns per task, are read from the transcripts of the baseline repeats already run for the noise bar, the measure of run-to-run variation. Her saved runs are those repeats, so these two signals need no new calls.

Only the third signal, effort sensitivity, costs anything: one or two cheap cells on the old model at a different effort. Together the three guide where repeat runs get budgeted.